**When the Claude API can't find what you asked for**

If a request points at a resource that the Claude API can't locate, the reply has status 404 and error type `not_found_error`. Two parts of the URL deserve a check. One is the endpoint path, and the other is every resource ID embedded in the URL. A mistake in either is where to look first.